**Env vars, repeated cases, conditional skips: which test helpers does anthropic-sdk-python want?**

Use pytest's own. The CLAUDE.md guide for contributors to the Anthropic SDK for Python (anthropics/anthropic-sdk-python) names three pytest tools to use in tests:

- `monkeypatch.setenv`, for setting an environment variable within a test
- `pytest.mark.parametrize`, for running one test over several cases
- `pytest.mark.skipif`, for skipping a test under a condition

This rule is one of several in the guide's advice on how to test. The others are to go through the public API with mocked HTTP, to use the shared `client` and `async_client` fixtures from `tests/conftest.py`, and to put streaming cases in `tests/lib/streaming/`.